**Q: My agent's skills folder has `{session_id}` in its S3 address. I figured Terraform would swap in a real session ID when it reads the agent. Is that how it works?**

It doesn't. In the Anthropic Terraform provider's `anthropic_beta_bedrock_agent` data source, which reads a Managed Agents agent on Amazon Bedrock, `{session_id}` in `skills.s3_mount.s3_uri` is returned as written. The value you read still contains the literal text `{session_id}`, braces included. The field has one other documented formatting rule: it gives the S3 folder with exactly one trailing `/`. If you compare `s3_uri` with a string of your own, expect both the unchanged `{session_id}` and that single final slash. The field is a read-only String, alongside `mount_path` and `region` in `skills.s3_mount`.